Lesson 1 of Anthropic's article "Building effective human-agent teams" is to work in public and give agents broad context. The reasoning is that agents build their understanding entirely from the text a team makes searchable, such as Slack, code, docs and meeting notes. Private messages, hallway conversations and restricted documents cannot supply agents with context. Anthropic puts it this way: "For an agent, if it's not written down and accessible, it doesn't exist."